A bookkeeping assistant built on Claude might line up supplier payments all day without being allowed to send any. Its developer supplies a tool for requesting or queuing each payment so that a person can release it, and keeps every money-moving tool out of the agent's toolset. That arrangement is the never-pay case, one of three setups for agents running with Anthropic's "Payments, account numbers, and financial records" system prompt block. The other two are an agent whose sole payment tool waits for human approval and an agent intended to send payments.